Three reports sit on Lena's desk before the quarterly review at a software training company, and they disagree. The ad platform shows one conversion total, the web analytics shows another, and the sales team's customer database shows a third. Her director wants to know which one is wrong.

For ChatGPT Ads, the attribution-reconciliation skill in the OpenAI Ads Optimizer plugin by Automations.app addresses this question. It explains differences between Ads Manager, analytics and CRM (customer relationship management) totals, using matched definitions and uncertainty. Lena gets an explanation of the gaps that compares the totals on the same definitions and accounts for what remains uncertain. The plugin is listed in the Claude marketplace as independent educational skills, not affiliated with or endorsed by OpenAI.